**Prompt caching in Contextual Retrieval**

Prompt caching helps manage costs when using Contextual Retrieval, and it is what makes Contextual Embeddings (adding relevant context to each document chunk before embedding) practical for production use cases. When the Claude Cookbook guide "Enhancing RAG with contextual retrieval" was published on September 13, 2024, prompt caching was available on Anthropic's first-party API. The guide described it as coming soon to the third-party partner environments AWS Bedrock and GCP Vertex.